Marisol produces a weekly talk show over Zoom and wants her guests arranged on a designed stage instead of in a plain grid. Her developer asks what tool allows this and what the Zoom software must support.

The tool is the Layers API (v1.5) of the Zoom Apps SDK. The Layers API reference in the zoom-apps-sdk skill, part of the partner-built Zoom plugin in the GitHub repository anthropics/knowledge-work-plugins, describes it as the way to build immersive video layouts and camera overlays. It provides rendering modes for custom visual experiences.

Two conditions affect her planning. The Layers API requires Zoom Client v5.10.6 or later, so earlier clients fall outside its requirement. Also, an app that uses the Layers API is categorized as an "Immersive App" on the Marketplace, and her show's app would carry that category.